# Troubleshooting: removing an organization admin through the Claude Admin API fails

**Symptom.** An offboarding script uses the Admin API, which manages organization members programmatically, to remove a member who is an organization admin. The removal does not go through.

The diagnosis starts with the type of organization, because Claude Console and Claude Enterprise organizations treat this request differently.

## The organization is Claude Enterprise

One sign is the credential: a Claude Enterprise (claude.ai) organization calls the Admin API with an Enterprise Admin API key rather than a Console Admin API key. In this case the API cannot remove organization admins at all. Changing the script will not help. Remove the admin in claude.ai organization settings at https://claude.ai/admin-settings.

## The organization is Claude Console

Removing an admin through the API is supported here, provided that the request carries the right credential. Check first which credential the script sends. Obtaining a different one may involve another person, since only someone with the admin organization role can create a Console Admin API key or sign in with the `org:admin` scope.

## The Console request returns 400 whatever the credential

In a few Claude Console organizations, the request to remove an admin returns a 400 error with any credential. If yours is one of them, swapping credentials will produce the same response.

## Make the failure visible

A request that fails to remove access leaves that access in place. Have the script check the result of each removal and report the admin as still present when the call does not succeed.